**Briefing: self-hosted sandboxes in Claude Managed Agents**

On May 19, 2026, Anthropic announced self-hosted sandboxes for tool execution in Claude Managed Agents. The feature was released in public beta, and the changelog entry lists its account type as API.

*What changed.* A sandbox, in this context, is the environment where an agent's tools run. As of the announcement, Claude Managed Agents can run tools in a sandbox that the customer controls instead of on Anthropic's infrastructure. The customer configures that environment, and both the tool execution and the files it uses run there.

*What did not move.* The agent loop stays on Anthropic's infrastructure. "Self-hosted" therefore describes the sandbox only. An agent that uses one is split across two places: Anthropic runs the loop, and the customer-controlled sandbox runs the tools.

*Where to set it up.* A self-hosted sandbox is created from the Environments page in the Claude Console. The screenshot that accompanied the changelog entry shows that page listing one cloud environment and one self-hosted environment.

*Key details*

- Product: Claude Managed Agents
- Announcement date: May 19, 2026
- Release stage at announcement: public beta
- Account type: API
- In the customer's sandbox: tool execution and the files it uses
- On Anthropic's infrastructure: the agent loop
- Created from: the Environments page in the Claude Console